`works without a sign-in, but claude.ai hasn't marked it as connected` is part of a message from `claude mcp add --web`, the Claude Code command that adds a remote Model Context Protocol (MCP) server to your claude.ai account as a connector. It means that Claude Code won't load that connector's tools, and the command stops. To use the server, add it to your Claude Code configuration with `claude mcp add --transport http`.